**Troubleshooting: GitHub pushes from an Anthropic-hosted Claude Code cloud session**

This entry covers cloud sessions in Anthropic-hosted environments. GitHub traffic from the session VM goes through an Anthropic proxy, called the GitHub proxy, which explains several behaviors.

**Symptom: pushing a tag fails.**

```bash
git push origin v1.2.0
```

If `v1.2.0` is a tag, the rejection is expected. The GitHub proxy refuses pushes of anything other than a branch.

**Symptom: deleting a branch on GitHub fails.** This is also expected, because the proxy rejects branch deletions.

**Symptom: a push reached a branch you believed was protected.** GitHub decides which branches a session can update. It applies the repository's branch protection rules and rulesets to the GitHub access you connected. When that access is able to bypass a rule, the rule does not block the session's push. Check whether the connected access has bypass ability for the rule in question.

**Symptom: you can't find your GitHub credential in the VM.** It isn't there. GitHub credentials are stored encrypted on Anthropic's servers and never enter the VM, which holds only a short-lived credential scoped to that session. The proxy adds the GitHub credential on the server side.

**Symptom: the VM is gone after you stepped away.** Session VMs are reclaimed automatically after a period of inactivity. Separately, you can delete a session yourself at any time. Every operation in a cloud session is logged for compliance and audit purposes.